# Decision guide: which managed setting refused my Claude Code plugin command?

Organizations can deploy managed settings that restrict Claude Code plugins. A refused command prints a policy message, and the usual remedy is to work out which setting is behind it and ask your administrator for a change. Start from what you were doing.

**Adding, updating or installing from a marketplace (a plugin catalog)?** `Marketplace source '<source>' is blocked by enterprise policy` points to `blockedMarketplaces` or `strictKnownMarketplaces`. Request that your location be allowed, or add one of the allowed sources listed in the message.

**Starting `claude` with `--plugin-dir`, `--plugin-url`, `--agents` or `--mcp-config`?** If Claude Code exited with a line like `--plugin-dir is disabled by your organization's managed settings (disableSideloadFlags)`, followed by `Plugins, custom agents, and MCP servers can only be loaded from sources your administrator has approved.`, the setting is `disableSideloadFlags`. It turns off the flags that load plugins, agents and servers from arbitrary paths.

**Running `claude plugin init` or `claude plugin enable`?** `Plugins from ~/.claude/skills/ are blocked by your organization's managed settings` concerns `skills-dir`, the source that stands for plugins loaded from that directory. Your administrator needs to add `{"source":"skills-dir"}` to `strictKnownMarketplaces` or remove it from `blockedMarketplaces`.

**Installing or updating a plugin with a `command` source?** `Command-sourced plugins are disabled by your organization's managed settings` and `The plugin was not installed or updated and its command was not run.` point to `disableCommandPluginSources`, or to `allowManagedHooksOnly` when the former is unset. Claude Code won't run the marketplace-declared command that produces the plugin. Ask whether the plugin can be published from a source type the policy allows.